Copying the shape of an add or list call when detaching a file from a Claude Managed Agents (beta) session puts the wrong ID in the wrong slot. In the Anthropic Go SDK, `client.Beta.Sessions.Resources.Add` and `List` are called with `session.ID` as the positional argument. Detaching targets one resource, so the positional argument is its `sesrsc_` ID, and the session travels in `anthropic.BetaSessionResourceDeleteParams`.

```go
if _, err := client.Beta.Sessions.Resources.Delete(ctx, resource.ID, anthropic.BetaSessionResourceDeleteParams{
    SessionID: session.ID,
}); err != nil {
    panic(err)
}
```